**Summaries Versus Raw Evidence in an Eval Run**

An eval run for a Claude-powered app produces tidy summaries along with raw records. During a hill-climb, where the app is edited and rescored round after round, the summary is tempting to read and easy to get wrong. Two areas show the pattern.

**The headline score.** A manifest may carry an aggregate field, but the number to report is the one recomputed from the per-instance values in `results.jsonl`. The reason is that aggregation fails quietly. Suppose, for illustration, three reps of a case score 0.3 each. Their mean is 0.3 and their sum is 0.9, so a mean-versus-sum mixup triples the apparent result and passes for a breakthrough until someone checks by hand. An implausibly good number is presumed to be a measurement bug until that cross-check clears it. The recomputation is a fixed step of the process, so that catching such a bug does not depend on luck.

**Request retries.** A final result can hide how many attempts it took. A runner fit for hill-climbing backs off with jitter (randomized waits) when it retries a request, and it counts each retry instead of absorbing it.

Who verifies the retry behavior depends on the runner:

| Runner | Retry check | Served-model check |
|---|---|---|
| `runner-scaffold.mjs`, from the `/claude-api` eval workflows | Asserted by default | Asserted by default |
| User-supplied | Must be made explicitly | Must be made explicitly |

The served-model check confirms which model handled the requests.